A new engineer at a logistics company is given an afternoon to prototype a dispatcher's assistant that keeps chatting while a slow route calculation runs. His laptop has an SDK installed months ago and nothing else set up, and he wants a checklist before writing code.

What he is building is a client for async tools in Claude Managed Agents (beta): a program that runs a slow custom tool in the background and messages the agent meanwhile. Three things must be in place first:

1. The latest version of the SDK, so the old install needs an upgrade.
2. A credential that the SDK can find, such as a CLI sign-in.
3. An agent environment.

With a discoverable credential, the Python client is created without arguments:

```python
from anthropic import Anthropic

client = Anthropic()
```